The persona template in the synthesize-research skill of Anthropic's product-management plugin opens with a persona name and a one-line description, followed by six headed parts. They cover who the persona is, what they are trying to accomplish, how they use the product, key pain points, what they value, and representative quotes. The opening line and three of the six parts read as follows:

```
[Persona Name] — [One-line description]

Key pain points:
- Top 3 frustrations or unmet needs
- Workarounds they have developed

What they value:
- What matters most in a solution
- What would make them switch or churn

Representative quotes:
- 2-3 verbatim quotes that capture this persona's perspective
```